The Anthropic-managed key is what Anthropic uses to encrypt your data when you haven't attached a key of your own. Its alternative, described with Enterprise Frontier Safeguards (EFS, in beta) and Enterprise Data Controls, is the customer-managed key (CMEK), which is held in your own key management service. Check which features a CMEK turns off before you attach one, because attaching it is permanent.